# Decision Guide: How Many Rounds Should an Eval Hill-Climb Run?

A hill-climb in the `/claude-api hillclimb` workflow repeats a cycle of changing a Claude-powered app and re-running a fixed eval. One answer, given before the loop begins, sets both when the loop stops and how often it checks in. Between check-ins the loop proceeds autonomously.

| Option | Behavior | Choose it when |
|---|---|---|
| Until plateau (recommended) | Continues until progress flattens or a guardrail slips, then reports | You have no reason to depart from the default |
| One round at a time | Proposes, runs, reports, asks again | You want to steer each change |
| N rounds | Runs N rounds, reports, asks whether to continue | You want a check-in after a count you pick |

**If you choose until plateau,** two values need setting. The loop ends once the target metric has improved by less than delta for K rounds in a row. It also ends if a guardrail, meaning a recorded metric that must not get worse, regresses outside noise.

- **K** should be 3 or more. Two flat rounds are not enough evidence to declare a plateau.
- **Delta** belongs above the noise floor measured for the eval before the climb. If the threshold is finer than the eval can resolve, round-to-round differences at that scale are noise, and the rule never fires honestly.

Measure the noise floor first, then pick delta, since the second value depends on the first.